**Moving between clouds while debugging refusals**

A company using Claude on Microsoft Foundry is weighing a move and checks where its refusal fixes are listed as supported. On AWS, the entries are Claude Platform on AWS, Amazon Bedrock, and Amazon Bedrock (bedrock-runtime). Claude Models on Google Cloud appears twice, once as Google managed and once as Anthropic managed. With Foundry and the Claude API, that totals seven platforms, and all of them are marked stable for refusals and fallback troubleshooting.